In a `user.message` event for Claude Managed Agents, `content` is a list of content blocks, and the user's words sit in a block of type `text`. Timing matters as well as shape. The session's event stream delivers only what happens after it opens, so open it first and send the message afterwards. The Python SDK dict looks like this:

```python
{
    "type": "user.message",
    "content": [{"type": "text", "text": "Review the auth module"}],
}
```